**Troubleshooting: workflow runs never start, or start for everything**

*Applies to:* Claude Managed Agents (beta), for agents whose `multiagent` block is `{"type": "multiagent_20261001", "workflows": {"type": "enabled"}}`. A dynamic workflow run is a job that the agent plans and spreads across other agents.

**Case 1: large batches are handled with no run.**

Searching for an endpoint that triggers a run leads nowhere, because no such API call exists. Your client sends the work as a `user.message`; writing the workflow and choosing to start a run are both up to the agent.

Check the agent's `system` prompt. Enabling workflows makes runs possible, but the agent should also be prompted to use them, so the prompt should always carry a line about when a run is wanted. A contract reviewer can use this wording:

```text
You review contracts. When you're asked to review more than a few contracts, start a workflow run that reads them in parallel and combines the findings. Review one or two contracts yourself, without a run.
```

For a single job, the user can also request a run directly in the `user.message`.

**Case 2: small requests start runs and token use climbs.**

Look for a blanket instruction such as "always use a workflow run" and delete it. Each agent in a run consumes tokens, so runs belong only to tasks that need them. Replace the blanket line with two lists drawn from the agent's domain: the tasks that call for a run (scanning a whole repository, checking many sources) and the small tasks that the agent should do itself. The contract prompt has both halves: "more than a few contracts" on one side and "one or two contracts" on the other. Set a session budget whenever workflows are on.